How long should a documentation-site bot stay alive after Claude says "the build has started" and stops talking? Its developer needs clear exit rules for a site build that takes several minutes.

The build is an async tool call on the Claude Messages API, answered first with `status: "running"`. Anthropic's example Python loop for async tools uses these rules:

- If Claude ends its turn while a call is running, the loop waits up to 30 minutes for a running call to finish, then sends the late results. If none finishes in that time, it ends.
- If Claude ends its turn with no call running, it ends.
- If the response stops for another reason, such as `max_tokens`, it ends and leaves that response out of `messages`.

The 30 minutes belong to the example program. An application sets its own limit, longer than its slowest tool takes.